**Stored settings compared with applied settings for a Claude Tag Slack workspace**

The Claude API's beta organization endpoints for Claude Tag can report a Slack workspace's settings in two ways. The stored view shows what the workspace holds itself. The applied view shows what is in effect there once inheritance is taken into account. The parameter `include_inherited` selects between them on Get Slack Workspace, `GET /v1/organizations/claude_tag/slack_workspaces/{id}`, which returns one workspace and its settings.

| | Default request | With `include_inherited=true` |
|---|---|---|
| Content of `settings` | What the workspace itself stores | What applies in the workspace once the organization's Slack defaults are taken into account |
| `sources` | Names the settings level that each value comes from | Names the settings level that each value comes from |

In the default view, a null setting is one that is not set on the workspace and is inherited. In the applied view, a settings level that could not be read makes the request fail with 503, because the endpoint will not resolve values against that level. The `sources` field is the constant across both views: it tells the caller which settings level supplied each value, with or without the parameter.

The collection endpoint accepts the same parameter. On List Slack Workspaces, `GET /v1/organizations/claude_tag/slack_workspaces`, passing `include_inherited=true` fills each workspace's `settings` with what applies in it. The failure rule is also shared, so a list request of this kind returns 503 rather than resolve against a settings level that could not be read.